# How to control location use for features in Claude Free, Pro and Max

On Anthropic's consumer plans, such as Claude Free, Pro and Max, certain product features benefit from location data. When you use one, Claude may take your IP address and determine a coarse-grained location from it, which here means your city or region. Asking Claude to find local results through web search is an example. This use is optional, and these steps show where to manage it.

1. **Identify where you use Claude.** The control depends on whether you are on the web or on a non-web surface, such as the Claude mobile app or the browser extension.
2. **Use your privacy dashboard for the feature setting.** From the dashboard you can disable the use of location data to enhance product features like web search.
3. **Use your device for non-web surfaces.** Claude's access to location data for surfaces such as the mobile app and the browser extension is managed at the device level.

## What the dashboard setting leaves in place

Disabling location for features affects only the optional use. Separately, Anthropic infers your location at the country/region level for platform security and anti-abuse, and that inference is mandatory. It continues after you change the dashboard setting, and it cannot be toggled off.

These steps also apply to the accounts on those plans that use Claude Code. Commercial products such as Claude for Work and the Anthropic API have their own documentation.